A freelancer maintaining a plant-nursery inventory agent has one saved HTTP request template, built months ago for starting sessions on Claude Managed Agents. He duplicates it to kick off a memory reorganization job, changes the request path and body, and finds that he has no access.

The copied template carries only the `managed-agents-2026-04-01` beta header. The job he wants is a dream, a research preview feature in which Claude turns a memory store and past sessions into a new, cleaned-up store. Dream endpoints require the `dreaming-2026-04-21` beta header, and `managed-agents-2026-04-01` on its own doesn't grant access to them.

One fix is to send `dreaming-2026-04-21` on the dream request. Another is to make the call through the SDK, which sets the right header on each call. In Python:

```python
for listed_dream in client.beta.dreams.list(limit=20):
    print(listed_dream.id, listed_dream.status)
```